After the Claude API answers a request with an error response (4xx or 5xx), a developer often needs the status and the response headers to diagnose it. The Anthropic Python SDK puts both on the exception. The status is in `status_code`, and the headers come with the raw `httpx2.Response` stored in `response`. The exception class that carries these attributes is `APIStatusError`, which differs from `APIConnectionError`, the class used when the SDK can't reach the API.